**Matching Marketplace OAuth settings to Rivet code**

An exact match is what the Zoom plugin (Anthropic's knowledge-work-plugins repository) asks for between the Marketplace OAuth redirect URI and the code: it has to equal `installerOptions.redirectUri` on the Rivet `TeamChatClient` together with the callback path behavior. Scopes need checking too, since every scope required by the app's `endpoints.*` API calls, such as the one below, has to be included. Both rules appear in the Rivet getting-started pattern under "Required Marketplace Wiring".

```javascript
const channels = await teamchatClient.endpoints.chatChannels.listUsersChannels({
  path: { userId: "me" },
});
```